**Porting our WAG setup from cURL to Java and C#. What do `mcp_server_url`, `scope` and `aud_tenant` turn into?**

The SDKs for Java, C#, PHP and Go spell the fields of a `wag` credential (the vault credential for workload authorization grants, a Claude Managed Agents beta available by request) their own way:

| API field | Java | C# | PHP | Go |
|---|---|---|---|---|
| `mcp_server_url` | `mcpServerUrl` | `McpServerUrl` | `mcpServerURL` | `MCPServerURL` |
| `scope` | `scope` | `Scope` | `scope` | `Scope` |
| `aud_tenant` | `audTenant` | `AudTenant` | `audTenant` | `AudTenant` |

Watch the capitalization of the server URL field, which differs in all four languages: Java and C# end in `Url`, while PHP and Go end in `URL`.